**Where shopping agent settings live in anthropics/commerce-agents**

Cart caps, grounding lexicons, the `enable_*` system switches, and the agent's capabilities and domain rules are gathered in one configuration in the shopping agent core of Anthropic's anthropics/commerce-agents repository. A business deploying the Claude-based shopping agent builds this configuration itself, while most of the `shopping_agent` package is used as is. It is called `ShoppingAgentConfig`, and the module that defines it is `config.py` under `shopping-agent/core`.